`thinking: {"type": "disabled"}` is the Messages API setting that turns off thinking, the reasoning that Claude does before it answers. The value works only on Claude models that accept it, and just a few models allow thinking to be turned off. In a request body the field reads:

```json
"thinking": {"type": "disabled"}
```

Lowering effort, the control over how many tokens Claude spends on a response, is the better first step before disabling thinking.